A guide written by `/legal-clinic:build-guide`, a skill in the legal-clinic plugin of Anthropic's claude-for-legal repository, leaves the clinic's supervision model in place. That model is chosen at cold-start setup and takes one of three forms: formal queue, configurable flags or lighter-touch. The guide's review gates, which decide what student work needs the supervisor's review, refine the model for a single practice area. They do not replace or override it.